Freelance illustrators using an invoicing helper want it to recall how they like line items worded and which project they are billing. The developer, working in Python, has been reloading those details from a spreadsheet. Claude Managed Agents handles this with a memory store (public beta), a workspace-scoped set of small text documents that outlives a session. Given an existing `agent`, `environment` and `store`, this call creates a session in which the agent can read and update it:

```python
session = client.beta.sessions.create(
    agent=agent.id,
    environment_id=environment.id,
    resources=[
        {
            "type": "memory_store",
            "memory_store_id": store.id,
            "access": "read_write",
            "instructions": "User preferences and project context. Check before starting any task.",
        }
    ],
)
```

The store has to be attached here, at session creation. Credentials, API keys and tokens must never be written to it, since memories are replayed verbatim into later sessions.